**Q: Claude Code put a `Co-Authored-By` trailer on my commit and I never asked for that. Where did it get the idea?**

The rule may have come from a system reminder. Claude Code adds context of its own to the conversation alongside your messages, so Claude can follow a rule that you didn't write. That added context includes:

- your CLAUDE.md files
- the instructions of your output style
- a note that a file Claude edited earlier has since changed on disk
- the commit and pull request attribution lines

A `Co-Authored-By` trailer is one example of such a rule. To change or remove the attribution lines, use the `attribution` setting.